A media holding company runs two Claude organizations, one for its magazines and one for its radio arm. An analyst wants a side-by-side table of their throughput ceilings, joins the rows on each entry's top-level `id`, and gets no matches.

In the Rate Limits API, part of the Claude Admin API, each entry describes a rate limit group, and the entry's own `id` differs from one organization to the next. Joining on the `models` list is also unreliable, since it changes when Anthropic moves a model between groups.

The stable key is the `id` inside the entry's `group` object, which starts with `rlg_`. A group has that same `id` in every organization and on every workspace override, and it never changes. The analyst joins on it, and the company's own catalog of groups can use it as a key too.